**The induced API error check**

The induced API error check makes an API call fail on purpose in the eval runner for a Claude-powered app, then inspects the result that the runner wrote for that case. A correct runner records:

```
status: error
```

An incorrect one records `grade: 0`. The check belongs before the first paid full run, and any runner that writes a zero grade for the failure needs fixing first.